A backend developer starts Claude Haiku 4.5's reply for it, ending his request with an assistant message that closes on `{`. The response skips the introduction, but his parser rejects it. The text begins with `"athletes":[` and the opening brace is missing.

That is expected with assistant-message prefill. Claude continues after the text you supplied, so the prefilled `{` is not part of the returned text. It has to be put back before parsing. In Python, with the reply text stored in `message`:

```python
output_json = json.loads("{" + message[: message.rfind("}") + 1])
```

The line adds the brace at the front and cuts the text at the last `}`. Prefill is accepted only on the legacy Claude Haiku 4.5 (`claude-haiku-4-5`); Claude Opus 5.5, Claude Sonnet 5.5, Claude Fable 5.1 and Claude Haiku 5.5 return a 400 for it.